# Worked Example: Retuning Risk Calibration in the product-legal Plugin

A product lawyer who uses the product-legal plugin from Anthropic's claude-for-legal repository decides that a pattern her profile rates as "fine" deserves more scrutiny. Risk calibration is the part of the profile that sorts issues into "P0 blocker", "needs a real look" and "fine" for her particular company, with examples anchoring the three labels.

She says "retune my calibration", one of the phrases the customize skill lists as a reason to run. She could also type `/product-legal:customize` and pass a section name or a description of the change as the argument.

The skill sets an order for Claude to follow. Claude is to show the current rating of "fine" and ask for the new value, which here is "needs a real look". Before anything is written, Claude is to explain what changes downstream. The skill supplies this wording for such a tightening:

> `/is-this-a-problem` and `/launch-review` will start flagging this pattern. Existing reviews stay as written; re-run if you want the new posture applied.

After she confirms, Claude is to write the value to the config. A review she completed before the edit keeps its text until she re-runs it.

Suppose she also wants a stricter marketing claims posture. That part of the profile covers puffery versus substantiated claims, comparative claims framing, superlatives and house rules for AI-feature claims. Because the skill handles one change at a time, this edit is treated separately. Its stated effect is that `/marketing-claims-review` will flag more language as needing substantiation or reframing.